**Quick one: who gets access to a custom Skill on the Claude API versus in Claude Code?**

The two surfaces share Agent Skills differently. On the Claude API, sharing is workspace-wide: once a custom Skill is uploaded, every member of that workspace can access it. Claude Code offers three options:

- **Personal:** put the Skill directory in `~/.claude/skills/`.
- **Project-based:** put it in `.claude/skills/`.
- **Plugin:** share it through Claude Code plugins.

A commit-message Skill meant only for you would go in the personal directory, while one that describes a codebase's conventions fits the project directory. One cloud exception applies: on Claude Models on Google Cloud (Anthropic managed), an IAM role spans every workspace in the Google Cloud project, so workspaces there don't separate Skill access.